**Quick spec check on the logo inside the Claude button: color, side, size?**

For the sign-in and Linked billing buttons of Claude Platform OAuth (beta), the logo is filled with `#D97757`. That one value covers the light button, the dark button and the standalone `claude-logo.svg` file. The logo comes before the words. It measures 20 by 20 pixels, with 10 pixels between it and the words, when the button has its default 14-pixel font size and the page's root font size is 16 pixels. Both measurements scale with the button's font size:

```css
.claude-button svg {
  flex: none;
  width: calc(20em / 14);
  height: calc(20em / 14);
}
.claude-button path {
  fill: #D97757;
  stroke: none;
}
```

The spacing comes from `gap: calc(10em / 14)` on `.claude-button`.